A trip planning app streams the model's reasoning summary into a side panel with `display: "summarized"`. On Claude Opus 5.5 the panel filled in while the model worked. On Claude Opus 5.6 it stays blank for a while, and the client sometimes disconnects because its idle timer resets only when text arrives.

The timing of thinking summaries changed. Claude Opus 5.5 streams each summary during the reasoning. Claude Opus 5.6 returns each summary after the reasoning ends, and the rest of the response still streams.

The connection isn't silent during the wait: while Claude Opus 5.6 thinks, the API sends an empty `thinking_delta` event about once a second. The client should reset its idle timeout on any event, including these empty ones. The app should also show progress in the panel during that period, so travelers can see that the request is still running.